A wine merchant's cataloguing agent visits producers' sites and has Claude magnify each bottle label to read the vintage. Nothing about the capture size changes during a run, yet after a couple of dozen pictures the Claude API answers with `invalid_request_error`.

The cause is the running image total. With the browser use tool (`browser_toolset_20260801`), each request carries the earlier tool results, and the screenshots and `zoom` images inside them all count. When the request holds more than 20 images, a stricter per-image limit takes effect, so a size that passed early in the conversation can now be too large.

Since the API doesn't downscale toolset images, the application must resize them itself before returning them, choosing dimensions that fit the stricter limit when runs are long. The computer use tool's guidance on managing screenshot history applies to browser executors as well.